**Feeding several user messages to the TypeScript Agent SDK**

Several user turns reach the model as objects yielded from an `async function*`, each with the fields `type`, `session_id`, `message` and `parent_tool_use_id`:

```typescript
yield {
  type: "user",
  session_id: "",
  message: { role: "user", content: [{ type: "text", text: "What is 5 + 3?" }] },
  parent_tool_use_id: null
};
```

Timing each yield is the developer's job, and a plain string prompt must be reworked into this form. The generator, named `createInputStream` here, becomes the `prompt` of `query()`, the V1 API of the TypeScript Agent SDK: `query({ prompt: createInputStream(), options: { model: "claude-opus-4-7" } })`.